# How to Prepare a Linux Host for Managed Agents Memory Stores

These steps apply to a self-hosted environment in Claude Managed Agents (beta), where a worker process on your machine mounts memory stores, the persistent collections of memory files attached to a session.

**1. Confirm the filesystem.** The worker opens memory files with `O_NOFOLLOW`, so it needs a POSIX filesystem, and Windows hosts are unsupported. Anthropic also recommends that the filesystem be case-sensitive, which keeps two memory paths that differ only in letter case from colliding.

**2. Create the parent directory before the worker starts.** The user that runs the worker must be able to write to `/mnt/memory`:

```bash
sudo mkdir -p /mnt/memory && sudo chown "$USER" /mnt/memory
```

This command is for hosts other than macOS. A Mac has a read-only root volume and needs a separate procedure based on `/etc/synthetic.conf`.

**3. Leave the store directories to the worker.** Every attached store has a `mount_path`, written `mountPath` in Java and PHP and `MountPath` in C# and Go. An example is `/mnt/memory/user-preferences`. The worker makes this directory on claiming a session and deletes it once it is finished with that session. Creating it ahead of time breaks the session, because the worker fails the work item whenever something is already at that path. An empty directory is enough to cause the failure.

**4. Start a worker that can mount stores.** Run `ant` CLI 1.33.0 or a later release, or use `EnvironmentWorker` from the Python, TypeScript or Go SDK.